**We run Claude through Microsoft Foundry. Can we get fast mode for Opus 5.5 there?**

Yes, provided that your deployment is hosted on Azure. When Anthropic announced that fast mode for Claude Opus 5.5 had left research preview, it also said that Opus 5.5 fast mode reaches Claude in Microsoft Foundry, for deployments hosted on Azure. That hosting condition is part of the announcement, so confirm where your deployment is hosted.

The illustration that accompanies Anthropic's changelog entry shows a Foundry JSON request body using the identifier `claude-opus-5-5-fast`. The Foundry availability was announced for Claude Opus 5.5 specifically, while fast mode on Claude Opus 5 and Claude Opus 4.8 was still a research preview.